**Q: When it's time to rotate the encryption key on an Anthropic Workspace, my plan is to make a new key configuration and point `external_key_id` at it. That should work, shouldn't it?**

That plan won't work. A Workspace's `external_key_id`, the ID of its customer-managed encryption key (CMEK) configuration, is write-once. After a key is attached to a Workspace, it cannot be detached or replaced, as the Anthropic Terraform provider's reference for the `anthropic_beta_workspaces` data source documents.

Rotation happens on the cloud side instead. To rotate key material, rotate the underlying key on your cloud KMS. The Workspace's `external_key_id` stays the same through that rotation.